**Q: I manage our organization's Claude for Work account, and someone asked me whether Anthropic can use our data for research or statistics and hold on to it beyond the normal periods. What should I tell them?**

Tell them that it depends on your organization's contract with Anthropic. If the contract permits it, Anthropic may anonymize your organization's data for research or statistical purposes. When that happens, Anthropic may retain the anonymized information for longer. This applies to commercial products such as Claude for Work and the Anthropic API, and the permission in the contract is the condition, so the contract is the document to check. Anthropic's Trust Center and Data Processing Addendum give more information about its privacy practices.